**An admin page that nobody has to build**

Three sprints into a recipe-planning app, the team has a backlog ticket for a small internal website: list the agents, start a test run, edit stored credentials. For now, those chores are done with one-off scripts.

The ticket can be closed, because their self-hosted Claude Managed Agents server already serves such a webpage, called the console. It lives at the same address as the server's API, so a server that applications call at `https://cma.example.com` serves its console at `https://cma.example.com/`.

From a browser, with no SDK or CLI, people use the console to create agents and run sessions. They also manage environments, credential vaults, memory stores, and skills there. An administrator has to set up sign-in once before the team can log in.